Between its agent server and the inference provider, a fitness-coaching startup keeps a middle layer that rewrites every outgoing model request. One of its rewrites injects a caching marker into the request body. The team runs self-hosted Claude Managed Agents 0.16.0 and is listing what might break on upgrade day.

The injected marker belongs on that list. For upgrades from 0.16.0 or earlier, model calls made by the new release can fail when a proxy adds `cache_control` to them. The fix is made on the proxy itself: turn off the behavior that inserts `cache_control`, so that the proxy no longer adds the field to the server's model calls.

Like most upgrade preparation, this change is made while the old release is still running.